A government department may already be able to reach Claude through its cloud provider and still need a starting point for putting it in the hands of its teams. Anthropic scheduled a one-hour webinar for departments in that position, set for 3:00 to 4:00 PM GMT on January 20, 2027. The event was listed under the name "Best Practices for Government: Expanding Claude Across Your Department", with Anthropic's James Lowe, Aidan Patrick and Nini Mishra as featured speakers.